An engineering manager might want a script to collect, day by day, what Claude Code cost the organization and how its tools were used. Programmatic access to that kind of data opened on September 10, 2025. The metrics were aggregated daily and included cost data, tool usage statistics, and productivity metrics. Anthropic launched this access under the name Claude Code Analytics API.